An identity engineer already has a script that supplies credentials through `inferenceCredentialHelper` in Claude Desktop on 3P. It reads `CLAUDE_HELPER_CONTEXT` and occasionally stops to ask for input. He hopes to reuse it unchanged to supply tokens for an internal MCP server.

The matching feature is the headers helper, set with `headersHelper` on a `managedMcpServers` entry, which prints request headers as a flat JSON object. It follows the `inferenceCredentialHelper` execution model, with three differences that affect his script. The headers helper has a 30-second time limit, it receives no `CLAUDE_HELPER_CONTEXT`, and it cannot prompt for input. He has to remove both dependencies and keep the run within 30 seconds.

Two limits on scope also apply. The helper works only for servers provisioned through managed configuration. On `oauth` entries it never replaces the `Authorization` header.